An internal-tools developer at a radio network wants his asset register to record each new machine identity, who made it and when. The reply from the Claude API's beta endpoint `POST /v1/organizations/service_accounts` supplies this. It returns a `BetaServiceAccount` object, and the example 200 response looks like this:

```json
{
  "id": "svac_01SDCCSbTxrXDpWc1phhtcfK",
  "archived_at": "2019-12-27T18:11:19.117Z",
  "archived_by_actor_id": "archived_by_actor_id",
  "created_at": "2024-10-30T23:58:27.427722Z",
  "created_by_actor_id": "created_by_actor_id",
  "description": "description",
  "name": "ci-deploy-bot",
  "organization_role": "admin",
  "type": "service_account",
  "updated_at": "2024-10-30T23:58:27.427722Z",
  "updated_by_actor_id": "updated_by_actor_id"
}
```

He stores `id`, `name` and `organization_role`, takes the time and creator from `created_at` and `created_by_actor_id`, and can check that `type` is `"service_account"`. The update and archive fields follow the same pairing of a timestamp with an actor ID. The call itself requires an `org:admin`-scoped OAuth access token rather than an Admin API key.